A hotel group's administrator wants front desk staff to talk with Claude on their phones and look things up online. Revenue analysts should also be able to run calculations, generate files, and have context carry over from one conversation to the next.

Custom roles on the Claude Enterprise plan expose these as four separate capabilities. Chat gives access to chat on web, desktop, and mobile apps. Code execution and file creation allows running code and creating files in conversations. Memory allows using memory across conversations. Web search allows using web search in conversations.

She gives the front desk role Chat and Web search, and the analyst role all four. Each feature must be enabled at the organization level first, and staff need their role set to "Custom" for the custom roles to apply.